**Auto-validation in the Claude directory submission portal**

Auto-validation is a feature of the Claude directory submission portal, the developer portal Anthropic announced on September 25, 2026 for submitting plugins to the Claude directory. Each submission is checked and safety-scanned as soon as the developer submits it. Anthropic gives the purpose as letting developers catch issues early.